# Pre-run checklist for a Java tool runner program

Work through these checks before running a Java program that uses the Anthropic SDK's tool runner. The tool runner is a beta feature that executes Claude's tool calls, returns the results and manages conversation state.

1. **Imports.** `BetaRunnableTool` and `BetaToolRunner` come from `com.anthropic.helpers`. `MessageCreateParams` is the beta class in `com.anthropic.models.beta.messages`.
2. **Client.** It is created with `AnthropicOkHttpClient.fromEnv()`.
3. **Dependencies.** Any application object that a tool uses, such as a database client or an API wrapper, is constructed before the tool. The tool's function is a lambda, so it refers to that object directly.
4. **Registration.** Every tool has its own `.addTool(...)` call on the builder, so two tools mean two calls.
5. **Entry point.** The call passes through the beta namespace, `client.beta().messages().toolRunner(...)`.
6. **Loop.** The returned `BetaToolRunner` is iterated with an enhanced `for` statement that yields `BetaMessage` objects.

The program below passes all six checks. `GetWeather` is an annotated input class with public `String` fields `location` and `unit`, and `WeatherService` is an application class whose `currentWeather` method returns a string.

```java
AnthropicClient client = AnthropicOkHttpClient.fromEnv();
WeatherService weatherService = new WeatherService();

BetaRunnableTool getWeather = BetaRunnableTool.of(
    GetWeather.class,
    input -> BetaToolResultBlockParam.Content.ofString(
        weatherService.currentWeather(input.location, input.unit)));

BetaToolRunner runner = client.beta()
    .messages()
    .toolRunner(MessageCreateParams.builder()
        .model(Model.CLAUDE_OPUS_5_6)
        .maxTokens(1024)
        .addUserMessage("What's the weather like in Lisbon?")
        .addTool(getWeather)
        .build());

for (BetaMessage message : runner) {
    IO.println(message);
}
```

`Model.CLAUDE_OPUS_5_6` selects Claude Opus 5.6, one of the models that the tool runner supports. The loop finishes when a message arrives without a tool use, when the code executes `break`, or when a limit set with `.maxIterations()` is reached.